The lone programmer at a small tour operator wants her Model Context Protocol (MCP) server to show the trip summary and get a clear confirmation before it books anything. She needs the exact reply that makes the client display a form.

In MCP protocol version 2026-07-28, this is form-mode elicitation, in which the client collects structured data from the user. Her server answers the tool call with an `InputRequiredResult`:

```json
{
  "resultType": "input_required",
  "inputRequests": {
    "bookingConfirmation": {
      "method": "elicitation/create",
      "params": {
        "mode": "form",
        "message": "Please confirm your Barcelona vacation booking: flights June 15-22, beachfront hotel, total $3,000.",
        "requestedSchema": {
          "type": "object",
          "properties": {
            "confirmBooking": { "type": "boolean" }
          },
          "required": ["confirmBooking"]
        }
      }
    }
  },
  "requestState": "opaque-string-from-the-server"
}
```

The `params` hold the `mode`, the `message` and the `requestedSchema` that the client turns into a form. The client returns the answer under the same `bookingConfirmation` key and echoes `requestState` on its retry. The server may send this only if the client declared form mode.